Before a newly added AWS account or Google Cloud project starts attributing Claude requests to end customers, link it to the Anthropic organization that creates your profiles, and let it send only identifiers of profiles you made. Amazon Bedrock and Claude Models on Google Cloud (Google managed) can return success without confirming a match, so the response won't verify this for you. These two sending rules apply to every user profile ID on both platforms.